**How deep is the content mode nested in a Ruby client's tracing options?**

Choosing a content mode for OpenTelemetry tracing of Claude API calls is done at client construction in Ruby, and two details decide whether the code has the right shape. One is the type: the mode is written as a symbol, for example `:content`. The other is the position: starting from `Anthropic::Client.new` in the Anthropic Ruby SDK, go into the `open_telemetry:` hash, then into its `traces:` hash, and set the symbol on the `content_mode:` key.

```ruby
client = Anthropic::Client.new(
  open_telemetry: {
    tracer_provider: OpenTelemetry.tracer_provider,
    traces: {
      content_mode: :content
    }
  }
)
```